**Q: What is Axe Accessibility? I saw the name while browsing Claude plugins.**

Axe Accessibility is a plugin listed in the Claude marketplace on claude.com, at claude.com/marketplace/plugins/axe-accessibility. Its listing describes it as "Deque's accessibility toolkit for coding agents," meaning that it equips an AI agent that writes code with tools for accessibility work on user interfaces. The plugin bundles the Axe MCP Server, which runs on your own computer, with four skills named mcp-audit, mcp-generate-instructions, mcp-setup and mcp-usage. The listing page carries an "Add to Claude" link, which opens in a new tab.